**Is `limits.stream_idle_timeout` the setting that closes my app's event stream on self-hosted Claude Managed Agents? The name suggests so.**

No, that one concerns model calls. `limits.stream_idle_timeout` (`CMA_LIMITS__STREAM_IDLE_TIMEOUT`, default `5m`) is how long a model call's response can deliver nothing before the server gives up that attempt. A client's event stream is covered by `limits.event_stream_idle_timeout`.

Model calls have a second limit, `limits.model_call_timeout` (`CMA_LIMITS__MODEL_CALL_TIMEOUT`, default `20m`). It's how long one model call can run before the server cancels it, and retries count toward that time. With the defaults, five silent minutes end a single attempt, and twenty minutes end the call as a whole.